The Comprehensive Network Diagnostic Pattern is a JavaScript example in the probe-sdk skill of the Zoom plugin, which lives under `partner-built/zoom-plugin` in Anthropic's knowledge-work-plugins GitHub repository. It demonstrates running a network diagnostic with the Zoom Probe SDK. The example opens by importing the `Prober` class from the `@zoom/probesdk` package and creating one instance of it:

```javascript
import { Prober } from "@zoom/probesdk";

const prober = new Prober();
```

Both functions that the example exports work through this single `prober` object.